**Workload identity access to the file store bucket**

The workload identity of a self-hosted Claude Managed Agents server on Kubernetes needs access to the file store bucket, which holds file contents for the Files API (preview). The grant differs by cloud:

| Storage | Access |
|---|---|
| Amazon S3 | Permission to get, put, delete, and list objects, and to abort multipart uploads |
| Google Cloud Storage | Storage Object User role |
| Azure Blob Storage | Storage Blob Data Contributor role |